Lucía lets Dependabot's update pull requests through with one reviewer. After a colleague pushed a fix onto one of them, it suddenly needed two, and she suspected a bug. Claude Approvals was behaving as designed for this rule in `.claude/approvals.yml`:

```yaml
# under rules
  - purpose: "Two people, or one for Dependabot."
    paths: ["**"]
    verdict: { claude: comments, seats: 2 }
    override:
      - { if: "pr/opened_by = bot:dependabot", verdict: { claude: comments, seats: 1 } }
```

The fact `pr/opened_by` holds the account that opened the pull request. An override is another verdict under a condition, and after someone else pushes to a bot's pull request, an override on `pr/opened_by = bot:dependabot` stops lowering what the rule asks for.

A wider fact, `pr/authors`, holds the known authors: accounts that wrote or pushed a commit, plus the account that opened the pull request. It takes `ANY` or `ALL`, as in `"ALL pr/authors = bot:dependabot"`.